**Do I have to write IAM JSON from scratch before my team can use Claude Platform on AWS, or is there something I can just attach?**

You can attach a managed policy. AWS provides five for Claude Platform on AWS:

- `AnthropicFullAccess`
- `AnthropicReadOnlyAccess`
- `AnthropicInferenceAccess`
- `AnthropicLimitedAccess`
- `AnthropicSelfHostedEnvironmentAccess`

Every one of them applies to `Resource: "*"`, so none is tied to a particular workspace. If a role should only reach one workspace, write a custom policy that names that workspace's ARN as the resource. The ARN follows the pattern `arn:aws:aws-external-anthropic:{region}:{account-id}:workspace/{workspace-id}`, where `aws-external-anthropic` is the IAM service prefix for the platform.